`Senior-PM-Offer-Letter.docx`, the offer letter in the worked example of the job-post-builder skill from Anthropic's Small Business plugin, is based on `offer-letter-template.md` and pre-filled where data is available. `[JOB TITLE]` reads Senior Product Manager, and `[ANNUAL SALARY]` reads `USD 160,000–USD 185,000 — confirm exact figure with HR before sending`. The placeholders `[CANDIDATE FULL NAME]`, `[PROPOSED START DATE]` and `[OFFER EXPIRATION DATE]` are left blank. An at-will clause and a legal review disclaimer are both included.